`SDKUsageReport.rate_limits.extra_usage` in the TypeScript Agent SDK reports the usage-credits spend and cap for the billing period, as the server gives them. It is present when the plan has usage credits.

```typescript
extra_usage?: {
  is_enabled: boolean;
  monthly_limit: number | null;
  used_credits: number | null;
  utilization: number | null;
  currency?: string | null;
} | null;
```

Amounts are expressed in minor units of `currency`, which means cents for USD. `is_enabled` is `false` while usage credits can't pay for requests. `SDKUsageReport` is the structured `/usage` report; it is experimental and exported in Agent SDK v0.3.273 and later.